Subbly, an ecommerce platform with a plugin in the Claude marketplace, lists four batch tools, named for bundle items, collection items, order shipping items and variants. The plugin also lists tools named for cancelling an order, changing a customer balance, creating an address and creating a bundle:

```
batch_bundle_items
batch_collection_items
batch_order_shipping_items
batch_variants
cancel_order
change_customer_balance
create_address
create_bundle
```